**Q: Every example I've copied collects tool calls and assembles results by hand. Is that still how most people should handle multi-tool responses from Claude?**

Most applications shouldn't need that code. The Tool Runner in Anthropic's SDKs is the recommended choice: it handles Claude responses containing multiple tool calls and formats the results for you.

Hand-written handling earns its place when you need direct control over how the calls run. Typical reasons are custom batching, a particular ordering, or your own error handling, such as halting a sequence of writes after the first failure.

Going manual makes the formatting your job. You return one `tool_result` per `tool_use` block, matched by `tool_use_id`, all in a single user message, with the results placed before any text content.